There is no undo when you remove an end customer's user profile from Claude Platform, so reserve that step for the cases it's meant for. One case is an account closure. The other is a request from the end customer to have their data erased. A change in details, such as a company rebrand or an account you suspend, calls for an update instead, sent with `POST /v1/user_profiles/{id}`. The irreversible removal is `DELETE /v1/user_profiles/{id}` in the Claude API.